`max_tokens` accepts `0`, its minimum value, in the `params` of a request sent to the Claude API's beta `POST /v1/messages/batches` endpoint. With that value, the request populates the prompt cache without generating a response. The parameter otherwise sets the maximum number of tokens to generate. The setting appears in a Message Batch request's `params` alongside `model` and `messages`:

```json
"max_tokens": 0
```